**Zoom Scribe and its neighboring products**

Zoom Scribe, a file/storage transcription service, sits under Zoom `AI Services`, according to the Scribe skill in the partner-built Zoom plugin for Claude (anthropics/knowledge-work-plugins). The skill warns that related Zoom products may point users in other directions. RTMS is where users may be sent for live meeting streams. Meeting SDK Linux bots come up for visible in-meeting capture. AI Companion and the REST APIs come up for summaries and transcripts that Zoom itself generates. The skill files this under "Product Positioning Drift."